Having just locked the books, an assistant controller at a shipping company gathers the team to look back, but past sessions have drifted into general complaints. He wants a fixed set of prompts.

The close-management skill in Anthropic's finance plugin gives five retrospective questions to ask after each close:

1. "What went well this close that we should continue?"
2. "What took longer than expected and why?"
3. "What blockers did we encounter and how can we prevent them?"
4. "Were there any surprises in the financial results we should have caught earlier?"
5. "What can we automate or streamline for next month?"

In the skill's typical 5-day calendar, the retrospective takes place on T+5, the fifth business day after month-end, to identify process improvements. The skill does not provide financial advice, and qualified financial professionals should review close activities.